**Comparing the Google, Microsoft and Atlassian Plugins in the Claude Marketplace**

Ten plugins appear on the Claude Marketplace's "Most popular" list, which it describes as "The plugins teams reach for first": Google Drive, Gmail, Google Calendar, Microsoft 365, Canva, Slack, Notion, Atlassian, Figma and Supabase. A plugin is a connection between Claude and a team's apps, data or tools. Five of the ten come from three software families, and the families are packaged differently.

| Plugin | Apps covered | What the listing says it does |
|---|---|---|
| Google Drive | Google Drive | Searches, reads and uploads files |
| Gmail | Gmail | Drafts replies, summarizes threads and searches the inbox |
| Google Calendar | Google Calendar | Manages a schedule and coordinates meetings |
| Microsoft 365 | SharePoint, OneDrive, Outlook and Teams | Gives access to these apps directly in Claude |
| Atlassian | Jira, Confluence, Bitbucket, Loom and other Atlassian apps | Searches, reads and updates them |

Google's apps occupy three separate entries on the list, one each for files, email and calendar. A team wanting all three functions would look at three plugins.

Microsoft and Atlassian each appear once, with several apps named under a single plugin. The Microsoft 365 listing names four apps: SharePoint, OneDrive, Outlook and Teams. The Atlassian listing also names four, Jira, Confluence, Bitbucket and Loom, and then extends its coverage to other Atlassian apps.

Atlassian's entry carries a condition about access: the plugin searches, reads and updates those apps using the user's existing Atlassian permissions.